The digest skill in Anthropic's Enterprise Search plugin defines three categories besides Action Items for Claude to sort activity into. Decisions are conclusions reached in threads or emails, approvals or rejections, and policy or direction changes. Mentions are times the user was mentioned or referenced, plus discussions about the user's projects or areas. Updates are status changes on projects the user follows, document updates in the user's domain, and completed items the user was waiting on.